**Glossary of access terms: Claude Models on Google Cloud (Anthropic managed)**

**Consent screen.** A Google page that might appear when a person opens the Claude Console, asking them to allow it. It belongs to the Claude Console alone: requests that your own code makes through the API or an SDK are unaffected by it. People who sign in with Workforce Identity Federation never get it.

**Organization-level route.** A route whose target is the entire Anthropic organization, as opposed to one workspace. The permissions checked on the organization are the difference between `roles/claude.admin` (Claude Admin) and `roles/claude.user`. Admin allows everything User allows, plus those permissions.

**Service agent.** An identity created for a Google Cloud project when `claude.googleapis.com` is enabled there. Leave its role grants alone. Without them, the product no longer works in that project.

**Trusted.** One of three **Access to Google data** choices an administrator has when allowing the Claude Console app in the Google Admin console. It lets the app access every Google service, restricted or unrestricted, and doesn't confine the app to the scopes it requests. Pick it only when neither alternative is usable. The alternatives are **Specific Google data**, where the app can request only the scopes you specify, and **Limited**, which covers unrestricted Google services only and suits organizations that restrict none.

**Unconfigured third-party apps.** A Google Workspace or Cloud Identity setting in the Google Admin console, under **Security > Access and data control > API controls > Settings**. Google counts the Claude Console as a third-party app. With any value other than **Allow users to access any third-party apps**, Google can block people where it would otherwise show the consent screen. An administrator who restricts Google services might also have to allow the app.